Maintenance technicians at a factory ask an internal assistant about a long equipment manual stored as a PDF. They get useful answers but then scroll through the whole file to find the passage behind each one. The developer's workaround was asking Claude in the prompt to quote the manual in full, which adds output tokens and cost.

The Claude API citations feature fits here: Claude can cite PDF documents by referencing specific page numbers, which makes it easy to track where information came from. It is supported on all current Claude models, including `claude-sonnet-5-5`. The developer sets `"citations": {"enabled": True}` on the PDF's document block, then reads the pages with the Python SDK:

```python
for content in response.content:
    if content.type == "text" and hasattr(content, "citations") and content.citations:
        for citation in content.citations:
            if citation.type == "page_location":
                print(citation.document_title,
                      citation.start_page_number,
                      citation.end_page_number)
```

Only text content in the PDF can be cited at this time.